The `skill.md` file of the Chat SDK × Claude Managed Agents quickstart holds an ordered setup checklist, a debugging table and the project's gotchas. Those include the awaited handler and why fire-and-forget dispatch breaks on the web adapter, preview reconciliation, and the `ownedSession` check on conversation IDs supplied by the browser. It also covers `getUser` as the single auth boundary for all four API routes, the never-stored card with its strict client-side validation, the per-organization streaming gate, and proxies reaping the held response.